App Attest identifies an app, not the person using it. When an iOS or macOS app authenticates to the Claude API this way, through the beta Claude for Foundation Models Swift package, the access token its device receives carries no end-user identity. Any per-user logic therefore has to be handled by the developer within the app itself.